**How to study tools, MCP and agents in "Claude with Google Cloud's Vertex AI"**

These steps trace a path through three modules of the Claude Academy course "Claude with Google Cloud's Vertex AI" for a developer interested in tools and agents.

1. **Start with Tool use with Claude.** Work through tool functions, tool schemas, handling message blocks and sending tool results. Continue to multi-turn conversations with tools and using multiple tools, then finish with the lessons on the batch tool, tools for structured data, the text edit tool and the web search tool. Take the quiz that closes the module.

2. **Move to Model Context Protocol (MCP).** Study MCP clients and project setup first. The next lessons are on defining tools with MCP, the server inspector and implementing a client. Defining and accessing resources come after those, followed by defining prompts and using prompts in the client. Complete the MCP review, then allow 5 minutes for the module's quiz, which is the seventh of nine.

3. **Continue to Agents and workflows**, the module that follows the MCP quiz. Cover parallelization workflows, chaining workflows and routing workflows, then agents and tools, environment inspection, and the comparison of workflows with agents.

4. **Count what remains.** The course has nine quizzes: one ending each of the eight topic modules, and a final assessment quiz. This path includes three of the module quizzes, which leaves five module quizzes and the final assessment quiz. A completion badge is listed at the end of the course.